**`ANTHROPIC_ENVIRONMENT_KEY` stays on the host**

`ANTHROPIC_ENVIRONMENT_KEY` holds the environment key of a self-hosted Claude Managed Agents (beta) environment. The key gives access to every session in that environment. When each session runs in its own sandbox, keep the key out of the sandbox, because the agent's commands can read the worker's environment variables. Forward the work item's secret instead, which Anthropic issues for the one session and which the worker reads as `ANTHROPIC_WORK_SECRET`. Your API key must not be forwarded into the sandbox either.